# Troubleshooting List Review Cases (Claude API, beta)

These entries cover `GET /v1/compliance/review/cases`, the endpoint that lists Anthropic's compliance review cases about flagged messages.

**The request fails with a 400 error.** Check whether it sends the `anthropic-user-profile-id` header. That header without a `user_profile_id` query parameter produces a 400. Add the parameter or remove the header.

**A `user_profile_id` filter returns nothing.** An ID that matches no case within the key's reach yields no cases.

**A case no longer appears under a profile filter.** Each entry in a case's `transcripts` array is a flagged message with an `item_id` and a `user_profile_id`. The second value is null when the message belongs to no profile or when the profile can no longer be looked up. Once a case's messages have a null `user_profile_id`, the case stops matching the filter.

**Filtered results contain other profiles' messages.** This is expected. One matching message is enough to include a case, and the case may also hold messages of other user profiles.

**Cases older than the filter time come back.** `updated_at[gte]` includes slightly older cases on purpose, so that a sync loses no change. The other date-time filters are `updated_at[gt]`, `updated_at[lt]` and `updated_at[lte]`, plus `created_at[gt]`, `created_at[gte]`, `created_at[lt]` and `created_at[lte]`.

**The listing looks incomplete.** A response holds 20 cases by default, and `limit` ranges from 1 to 100. A short or empty page does not mark the end; only a null `next_page` does.

**A cursor does not work.** The opaque `page` value comes from an earlier response's `next_page` and is tied to the filters and sort order of the request that produced it.